**Q: If plugins in our Claude Enterprise org are encrypted with our own key, does that mean Anthropic has checked them for security problems too?**

No. Encryption and scanning are separate, and customer-managed encryption keys (CMEK) affect them differently. Skill and plugin security scanning is off in a CMEK organization. You can't turn the setting on, and skills and plugins are installed without a scan.

The encryption side does hold. For plugin versions in the Plugins API, your key covers each version's display name, description, version number, release notes, files, and list of components, such as its skills and commands. An internal plugin with a new command therefore has its files under your key, yet no scan runs when a member installs it.